Telling Claude what should be different about a proposed plan became part of the rejection step in Claude Code on December 3, 2025. A user turning down a plan could write the changes they wanted at that point. Version 2.0.57 introduced this as a feedback input shown when rejecting plans.